Two conditions govern who can update data controls for a Google Cloud project in the Claude API: the organization needs proven ownership of the project, and controls can be on for just one organization at any time. When a second organization already has them on, or switched them off a short while ago, the beta Update Google-Managed Project Data Controls endpoint answers with HTTP status 409 and a message giving the waiting time. The code for this conflict is `gcp_project_controlled_by_another_organization`.